**Q: When Claude writes me a report, where does it show up? Do I have to scroll back through the chat to find it?**

No scrolling back is needed. A draft that Claude writes in chat or in Cowork opens in a side panel next to the conversation, so the document and the discussion about it sit side by side. Reports, plans and briefs are all examples of drafts that open this way. Anthropic's changelog for Claude files this under the Artifacts feature, in an entry titled "Highlight part of a draft and Claude edits it right there." With the draft open beside the chat, you can select a passage in it and ask Claude to change that part.